**Troubleshooting entry: the upload succeeded, but using the `file_id` fails**

You uploaded a file to the Claude Files API and received a `file_id`, the identifier that later requests use in place of the content. A subsequent call now returns an error. Start from the status code.

**Status 404.** The body looks like this:

```json
{
  "type": "error",
  "error": {
    "type": "not_found_error",
    "message": "File `file_011CNha8iCJcU1wXNR6q4V8w` not found."
  },
  "request_id": "req_011CQFYcrRp7mCHLDsAYT8Qt"
}
```

Two causes share this response: the `file_id` doesn't exist, or your credentials don't have access to it. Compare the identifier in `message` with the one you stored. Files are scoped to the workspace they were uploaded in, so also confirm which workspace your API key reaches.

**Status 400 on a download.** This Python SDK call fails for your own uploads:

```python
file_content = client.files.download(file_id)
file_content.write_to_file("downloaded_file.txt")
```

Uploaded files carry `"downloadable": false` in their metadata. Downloads work only for files that skills or the code execution tool created.

**Status 400 on a Messages request.** Check two things. First, compare the file's type with the content block holding the `file_id`; a mismatch, such as an image referenced from a `document` block, triggers the invalid file type error. Second, compare the file's size with the context window. Storage accepts files that are too big to fit in a request, and a 500 MB plain text file sent to `/v1/messages` is rejected for exceeding the context window size.